**HTTP over stdio (MCP roadmap)**

HTTP over stdio is a planned deliverable on the Model Context Protocol (MCP) roadmap, updated 2026-11-16, and belongs to the Transports Working Group. It would make Streamable HTTP the single binding, spoken over stdin/stdout for local servers. The maintainers believe that HTTP/2 over stdio can provide multiplexed HTTP transport while retaining the security and lifecycle guarantees of a subprocess. This is a plan and a stated belief, and it may be delivered differently or deferred.